**Q: We're retiring one plugin marketplace and replacing it with a new Git repo. How much of that swap can the Claude Enterprise Plugins API do?**

Only the checking step. Creating a marketplace, connecting it to a repository, and deleting it are all done in claude.ai, and the Plugins API has no endpoints for those actions.

What you can automate is validating the marketplace content before anyone connects it. There are two endpoints for that:

```
POST /v1/organizations/plugin_marketplaces/validate_repository
POST /v1/organizations/plugin_marketplaces/validate_archive
```

A workable order is to validate the new content from your script with an Enterprise Admin API key, then have someone create and connect the new marketplace and delete the old one in claude.ai.